**Q: What's actually inside `capabilities` for a Claude model, and can I trust those booleans completely?**

Claude's Models API includes these entries in each model's `capabilities` object:

- `thinking.types.disabled`: thinking can be switched off
- `thinking.types.between_tools`: up-front thinking can be switched off
- `server_tools`: web search and code execution are accepted
- `code_execution` (top level): code in the code execution tool can call the request's other tools
- `async_tools`: slow tool results can be sent later

Don't read `supported: true` as a promise. With the thinking types, an effort level that the model disallows for that setting can get the request rejected. With server tools, your organization's settings can make it fail. With async tools, a call that can't be async or HIPAA readiness enabled on the organization can block it. Keep your error handling in place.